**Q: I'm a department head with delegated access to smart reports in Claude Enterprise. What happens if I run a report on a cost center that was just retired? Do I get an empty report?**

You won't get an empty report, because the request is refused. When a delegate tries to run a smart report with a group, department, or cost center selection that no longer exists, the report doesn't run, and you can pick again. Your choices in the **People in scope** menu are limited to the values assigned to you. If you need the replacement cost center, ask someone who manages smart reports access to open your row in **Manage access** and choose new values.